**Q: Are there cases where Claude unlinks my Personal Finance banks without me pressing "Unlink"? My company is moving me to a Team organization, and I may delete my account later.**

Both of those situations trigger it. If you move to a Team or Enterprise organization, Claude unlinks your banks when you start the move; Personal Finance is a US-only beta for Pro, Max, and Ultra plans and isn't available on Team or Enterprise. If you delete your Claude account, the banks are unlinked automatically as well, but that happens after the deletion is processed. A paid plan simply ending works differently: in that case your banks stay linked until you unlink them.